**New to this: do the square brackets in `event_deltas[]` need special handling when I call the Claude Managed Agents stream from a terminal?**

They do. `event_deltas[]` is the query parameter that enables live text previews on a Claude Managed Agents (beta) stream, and `[]` happens to be a shell glob pattern. Whenever you build the request in a shell, put the URL in quotes so the shell doesn't treat the brackets as a pattern:

```text
"/v1/sessions/{session_id}/events/stream?event_deltas[]=agent.message"
```

Percent-encoding the brackets as `%5B%5D` also works, and it names the same parameter:

```text
/v1/sessions/{session_id}/events/stream?event_deltas%5B%5D=agent.message
```